A Claude classification example, also described as request routing, is cited in an evaluation answer of the Claude Cookbook guide "Retrieval augmented generation" (July 2, 2024). It was measured on three metrics. Accuracy was 89.01%, the 95th percentile response time was 1.61 seconds, and the average cost per request was $0.0004. These values belong to that one example.